Ticket sales for a concert venue spike when a tour is announced, and the C# service that asks Claude to sort customer emails gives up on some calls during the rush. The team wants one extra try beyond what it gets now.

The Anthropic C# SDK controls this with `MaxRetries`. By default the SDK retries certain errors, including 429 Too Many Requests and 5xx server errors, up to two times. Setting the property when building the client changes the count for its calls:

```csharp
using Anthropic;

AnthropicClient client = new() { MaxRetries = 3 };
```

If only the email-sorting call needs the change, `WithOptions` applies it to that single call and leaves the original client as it was. Here `parameters` is a `MessageCreateParams`:

```csharp
var message = await client
    .WithOptions(options =>
        options with { MaxRetries = 3 }
    )
    .Messages.Create(parameters);
```